Last month a parking-garage operator added a second deployment of its Claude connector, with fresh credentials, beside one that has been running much longer. The older deployment's credential is about to run out, yet the admin page shows no alert.

That silence is expected for a Claude Enterprise MCP tunnel. The tunnel's page in claude.ai warns 30 days before the last valid connect token or certificate authority (CA) expires. While the newer install's token or CA lasts longer, the page says nothing about the older install's.

The warning has two more gaps. It never covers the server certificate, and it comes too late for the "Your own CA" option, where the CA has to be replaced more than 90 days early. The developer should set a reminder for each credential of both installs and use the page's warning only as a backstop.